**Why Claude Code usage bars can carry an "as of" note**

An "as of" note beside usage bars in Claude Code means that the figures are the last-known ones, displayed because the usage endpoint is rate-limited. Before July 14, 2026, the same situation produced an error screen. Release 2.1.208 introduced the fallback on that date, and the command it applied to was `/usage`.